**Reference card: three client events for a Claude Managed Agents session**

Over raw HTTP, a client speaks to a Claude Managed Agents session through a single route, `POST https://api.anthropic.com/v1/sessions/$SESSION_ID/events`, with the beta header `anthropic-beta: managed-agents-2026-04-01`. The body is always an object with an `events` array, and the `type` of each entry says what the client is doing. The route accepts several types, and three are compared here.

| Event type | Purpose | ID field | Payload |
|---|---|---|---|
| `user.message` | Give the agent a message | none in the example below | `content` blocks |
| `user.custom_tool_result` | Return the output of a tool that the client ran | `custom_tool_use_id` | `content` blocks |
| `user.tool_confirmation` | Answer a tool call that is paused for approval | `tool_use_id` | `result` of `allow` or `deny` |

A complete body for a user message looks like this:

```json
{"events": [{"type": "user.message", "content": [{"type": "text", "text": "Review the auth module for security issues"}]}]}
```

A custom tool result is sent once the agent has called a custom tool, the call has been allowed, and the client has executed the tool itself. This entry goes in the same `events` array:

```json
{"type": "user.custom_tool_result", "custom_tool_use_id": "sevt_abc123", "content": [{"type": "text", "text": "No linting errors found."}]}
```

The ID column is the easiest one to mix up. Only the result event has the `custom_` prefix on its field name. A confirmation uses plain `tool_use_id`, including when the paused call is to a custom tool. The value in either field is an event ID that begins with `sevt_`.